`IMeetingLiveStreamController`, `IMeetingQAController` and `IMeetingInterpretationController` are Windows-only controllers in the Zoom Windows Meeting SDK, each one step below `IMeetingService` in the SDK's tree of singletons. They are used, in that order, to start a live stream, add Q&A questions and enable interpretation. The singleton hierarchy guide in the partner-built Zoom plugin, part of Anthropic's knowledge-work-plugins repository, lists their paths:

```
IMeetingService → IMeetingLiveStreamController
IMeetingService → IMeetingQAController
IMeetingService → IMeetingInterpretationController
```